An offline reviewer for Claude Managed Agents (beta) is an optional job that you run yourself, apart from the sessions under review. It reads each session's events after they are written, using Claude as the reader, and flags behavior beyond what you granted the agent. Claude does the reading because long sessions contain too many events for a person to get through. The security review recipe in the Claude Cookbook supplies a review prompt, setup steps, and working code.